**Why a Claude Code review may omit minor findings**

Minor findings can be missing from a code review run through `claude -p` or VS Code when the model is Opus 5.5 or Fable and effort is set below max. Under those conditions, the December 17, 2026 release of Claude Code (2.1.352) changed `/code-review` to search for missed bugs and keep the minor items hidden. To see them, pass `--include-nits` or `--include-pre-existing`.

```
/code-review --include-nits
```